Yusuf's endpoint replies `200` with the text "Remember to use the staging database" each time Claude Code calls it. Claude never seems to see the sentence.

The endpoint is a Claude Code HTTP hook, which receives event JSON as a POST request. How a 2xx response is treated depends on its body:

* **Empty body**: success, equivalent to exit code 0 with no output.
* **JSON object**: parsed with the same JSON output schema as command hooks. A body that fails schema validation is a non-blocking error.
* **Anything else, such as plain text**: a non-blocking error, handled like a non-2xx status. Claude Code doesn't add the text to Claude's context.

Yusuf needs to return a valid JSON object, or an empty body when he has nothing to say. Events with their own failure contract, such as `WorktreeCreate`, are exceptions to these rules.